**An agent that defers tool results now also wants server-side fallbacks**

Picture a coding agent on the Claude Messages API that already answers its long builds with a running result and sends the outcome afterwards, the pattern called async tools. So far it has needed no beta header. The team then decides to turn on server-side `fallbacks`, which is in beta. That decision changes two things: the request must include the beta header for `fallbacks`, and the SDK call becomes `client.beta.messages.create`. Both requirements come from `fallbacks`, since async tools ask for neither.